Resending recent turns word for word does not rescue their `thinking` blocks when earlier turns have vanished, because the Claude API's preserved-thinking check covers the conversation before each block. Python logic combining `summarize(messages[:-k])` with `messages[-k:]` hits this. Verification succeeds only behind an on-demand compaction block from the `compact-2026-09-04` beta. Lacking that, use `drop_block` starting at the compaction, or strip the thinking and record the decision, but never mid tool round. With `messages[0]` intact and kind `blocks_removed`, the pattern is `tail_kept`.